**Q: After the three identical closing tasks in an escalated `/math-proof:siege` wave, what forms can the remaining queries take?**

Apart from at most two that may go elsewhere, they also target the missing statement, the one unproved step in the judge's chain to the goal, and each is self-contained. A query may be another byte-for-byte copy of the closing task, which counts as one more independent attempt. Otherwise it must be genuinely different, in one of four ways: a named approach not yet listed under 'Tried so far' in the running summary; a listed approach continued from its partial result, with that result spliced in; the hardest single step of the judge's sketch, posed as a self-contained claim; or an obstruction a result file raised, to be overcome or sharpened into a counterexample.